**Is a one-line "You are a..." system prompt worth anything with Claude, or does a persona need paragraphs to matter?**

One line is worth including. Setting a role in the system prompt focuses Claude's behavior and tone on your use case, and even a single sentence makes a difference. A role for a coding help tool can be as short as this:

```text
You are a helpful coding assistant specializing in Python.
```

That sentence tells Claude what kind of assistant to be and which specialty to bring. It belongs in the system prompt, which in the Anthropic Python SDK is the `system` parameter of `client.messages.create`. Role prompting is one of the general principles for current Claude models, including Claude 4.6 and later models and Claude Haiku 4.5.